**The email that arrives after a room booking ends**

Members of a coworking space book a conference room, talk for an hour, and later find a summary in their inbox. Claude writes it from instructions that the space's developer set once. Members see no settings for it and have nowhere to type a request.

This matches Claude Platform's typical meeting recap: end customers hold a meeting and get back a summary of it. Claude Platform labels offerings promptable or non-promptable by what end customers can do, and this one is non-promptable because of limited instructions. The label holds as long as the developer alone writes the instructions and members cannot add to or change them.

To stay in that class, the developer avoids giving members open-ended output through instructions tailored in their own words, prompted edits to the recap, or a chat.